**My UI feature needs a tweak to an MCP transport. The MCP Apps folks can just approve that, right?**

They can't. The MCP Apps Working Group maintains the extension for interactive user interfaces over the Model Context Protocol, but ownership of the core protocol is outside its scope. Any change to base MCP semantics, transports, or lifecycle is proposed through the SEP process, and it is owned by the relevant group or by the Core Maintainers. A transport tweak falls in that category even when a UI feature is the reason for it. The parts of your feature that sit within the extension, under the `io.modelcontextprotocol/ui` namespace, are what the MCP Apps Working Group handles.